**Whole-task wait and prompt length**

Whole-task wait is the time from the start of a Claude API job until its complete result is ready, as opposed to time to first token (TTFT), the delay before output begins. When whole-task wait is what matters, most of the time usually goes to writing output. A shorter prompt then mostly saves cost and removes few seconds. Prompt trimming works as a latency lever mainly in workloads where the first-token wait is the one that counts.